When a conversation running on Azure-hosted Microsoft Foundry needs to be condensed at the application's request, the model has to be one of seven. From the Opus family, Claude Opus 4.8, 5 and 5.5 are eligible. From the Sonnet family, Claude Sonnet 5, 5.5 and 5.6 are eligible, and Claude Haiku 5.5 completes the set. These are the models for which Microsoft Foundry (hosted on Azure) offers on-demand compaction, a beta capability of the Messages API.